Settings → Connections is where a user goes to withdraw Claude's access to their work record, and this can be done at any time. While the connection is active, another member's data can never be read, because every tool is scoped to the authorizing account. Both statements come from the Claude marketplace listing for the Find Your Great connector.